A logistics analyst named Hana asks her AI assistant for delivery routes, and the Model Context Protocol (MCP) server behind it answers with rows of coordinates. She pastes them into a separate mapping tool every morning because she needs to see the routes and click through them.

Her frustration matches the gap that MCP Apps was proposed to close. SEP-1865, created 2025-11-21, stated that MCP lacked a standardized way for servers to deliver rich, interactive user interfaces to hosts. That gap blocked many use cases needing visual presentation and interactivity beyond plain text or structured data.

With MCP Apps, the server's developer can offer the route view as an HTML UI resource that a tool references. It is an optional extension that her client and the server must negotiate. SEP-1865 records the accepted design; the current MCP specification is authoritative.